**A matching rule that an Anthropic update can break**

Anthropic's software updates can change how its outgoing requests look at the TLS level, and that can happen at any moment. A rule on your server that matched those requests yesterday could therefore stop matching them today. The property at risk is the TLS fingerprint, for example JA3 or JA4, and Anthropic advises against using it to identify the requests its services send to your systems.